An accepted risk recorded on the claude.ai Security posture page (headed Security Center) can stop applying without anyone touching it. That happens when the `review_date` end date is reached, when the current value of an automatic or information-only control changes, or, on some automatic controls, when the automatic check starts passing. A person can also remove or alter the entry by hand. These are the events that end a Security posture attestation, the recorded human statement about a control. The check-passes case is specific to attestations whose value is `accepted_risk`.